**Where did my artifacts go, and how do I find a chat from inside a project?**

I've used Claude for ages, and after the redesign I can't locate either one.

**Answer:** Artifacts now live in Library. In the new look, the beta layout for Claude on the web and Claude Desktop on Free, Pro, Max, and Ultra plans, Library is a sidebar item that holds your chats, including older ones, and your artifacts, arranged by day. To list artifacts, go to Library > Type > Artifacts > All types. A chat that belongs to a project is found differently: open the project itself. All of your projects are listed under Projects in the sidebar.